**Retried the claude.ai import, it failed again with an error code. What should I send my admin?**

Send a diagnostic report, and create it before you quit the app. In Claude Desktop on third-party (3P), open **Help > Troubleshooting > Generate Diagnostic Report** and click **Export to file**, which gives you a `.zip` file. Review what the report contains before you share it. Then give your administrator that `.zip` file along with the code from the import wizard, such as `IMPORTER_EXIT`, if the wizard displayed one. Your administrator can forward the report and the code to your organization's Anthropic representative.